**Briefing: Reporting in Windsor.ai for Paid Media**

**What it is.** Windsor.ai for Paid Media, found in the Claude marketplace on claude.com, is a plugin for creating, managing and reporting on ad campaigns from one chat. It spans PPC (pay-per-click) and paid social advertising on Google Ads, Meta Ads (Facebook, Instagram), TikTok Ads, LinkedIn Ads, Microsoft Ads (Bing) and Amazon Ads.

**The general report.** Spend, clicks and conversions are available by platform, campaign, ad set and ad. Two further measures carry a condition: CPA (cost per acquisition) and ROAS (return on ad spend) appear where they are reported.

**Search detail.** Google Ads and Microsoft Ads share one entry in the plugin's listing. Both offer search terms, keywords, impression share and Quality Score.

**Meta Ads detail.** Results are split four ways, by age, gender, country and placement. Creative metrics and lead metrics accompany them.

**LinkedIn Ads detail.** The breakdowns here apply to leads, which are reported by company, job title, seniority and industry.

**Amazon Ads detail.** The plugin reports ACoS (advertising cost of sales), ROAS, search terms and products.

**Points to note.** Search terms are named for three platforms: Google Ads, Microsoft Ads and Amazon Ads. Leads figure in two entries, as lead metrics for Meta Ads and as the subject of the LinkedIn Ads breakdowns. TikTok Ads is the one supported platform without a reporting entry of its own in the listing.